**Am I right that monday's agents get assigned work and reviewed the same way a human teammate would?**

Yes, that is how monday's Claude Marketplace listing describes them. monday offers two kinds of agents, ready-made and custom. Either kind joins the team, and the listing says to "Assign and review them like any teammate." It also claims that the agents start working right away once they join. The listing's heading for this capability is "Run an unlimited workforce for any job", which is its own framing of what the agents provide. monday is listed in the marketplace as an AI workspace powered by Claude, and its agents use Claude models.